A farmers' market finder for iPhone has Claude replying already. Now its developer has three open tickets: let Claude search the web, control how long a request waits, and record which host the app contacts. She is about to write a wrapper class for all three.

The entry point of Claude for Foundation Models (the beta Swift package for Apple's Foundation Models framework, OS 27 betas) covers them. She already creates it with a model and a credential:

```swift
ClaudeLanguageModel(name: .sonnet5, auth: auth)
```

The same `ClaudeLanguageModel` initializer takes three further arguments. `serverTools` configures server-side tools, the category that includes web search. `timeout` handles the waiting ticket. `baseURL` sets the host, and when she leaves it alone the value is `https://api.anthropic.com`, which is the answer to her third ticket.